**Two outcomes and the figures behind them**

Each operation actuals row leaves the backflush check in Claude for Manufacturing's `data-consolidate` skill with one of two marks. A row whose hours look posted rather than measured is `probable_standard`, and anything not marked that way is `recorded`. The numbers supporting a mark are kept with it: the work orders compared, the values per unit, and how many percent apart they sit. The field that carries those figures is `confidence_reason`.